A plain sentence is how a user requests a new ad campaign from one Claude marketplace plugin. To reach finance executives on LinkedIn, the request could read "Set up a LinkedIn sponsored content campaign targeting CFOs in the finance industry." For Google, a request can specify product, place and daily spend, as in "Create a Google Performance Max campaign for luxury watches targeting New York with a $50/day budget". Both prompts are examples from the listing for Adspirer Ads Agent.